**Citing the evidence in Anthropic's Zoom case study**

Anthropic's case study on Zoom AI Companion, Zoom's AI assistant, draws on three kinds of evidence. Each should be cited with its origin.

| Claim | Origin |
|---|---|
| 82% of leaders and 72% of employees had insufficient time between meetings or chats to complete tasks | Morning Consult survey commissioned by Zoom |
| 35% of leaders spent three or more hours daily on in-person meetings or email | Morning Consult survey commissioned by Zoom |
| 84% of leaders whose teams use AI reported faster task completion and increased productivity | Morning Consult survey commissioned by Zoom |
| Meeting summary accuracy improved 14% after Claude was added to Zoom's federated approach | Zoom's internal testing |
| AI feature quality improved dramatically, with much higher user engagement and satisfaction | Will Siegelin, Product Manager at Zoom |

The survey figures describe the working conditions Zoom wanted to address. The 84% figure covers leaders whose teams use AI. Zoom saw generative AI as a potential way to streamline workflows so users could focus on work needing human creativity and strategic thinking.

The 14% figure is the measured product outcome. It refers to the federated approach, Zoom's term for using Claude alongside other third-party models.

Siegelin's statement is qualitative. He attributed the quality gains to Zoom's ability to integrate new Claude models quickly, and he singled out automated meeting summaries and AI-assisted document creation as the features where engagement and satisfaction rose most notably.